**Deleting a metadata key from a user profile**

Leaving a key out of an update does not delete it from a Claude API user profile, because unsent keys keep their stored values. The way to delete one is to send it with an empty string. This follows from the merge behavior of the `metadata` parameter in the beta Update User Profile endpoint (`POST /v1/user_profiles/{user_profile_id}`), where string pairs are folded into what is stored and supplied keys overwrite earlier values. The body below drops an example key called `team`:

```json
{
  "metadata": {
    "team": ""
  }
}
```